`system` is where an agent in Claude Managed Agents (beta) keeps its system prompt, the text that defines the agent's behavior and persona. A value such as `"You are a helpful coding agent."` establishes who the agent is. The field is distinct from user messages, which should describe the work to be done. It isn't required, and the Ruby SDK spells it `system_`.